# Where a turn can pause, and when no token comes back

Enabling Resumable Messages, the Claude Platform beta behind the header `resumption-2026-10-08`, doesn't guarantee that every stop is resumable. A resumption token is what lets a later request continue the turn, and several conditions limit when one is issued.

The first limit concerns position. Four groups of requests can pause only directly after a server tool call or a server tool result:

- those sent to a model that can't continue an incomplete block
- those that include a strict tool
- those that specify an output format
- some of those that set `stop_sequences`

The second limit concerns the request itself. Compaction requests are never given a token. A response also gets none if the request needed to resume it would exceed the request size limit or the context window. Short responses might come without one, and other conditions can have the same effect.

Time adds a third case. When a request with the feature enabled reaches the server timeout, which is how long the API works on one request, the normal outcome is a 200 response carrying `stop_reason: "server_timeout"`. This can arrive before the configured value. If a token is present, the client resumes exactly as it would after `max_tokens`. A `timeout_error` response occurs only if the request has no new output or the API can't stop it cleanly.

A missing token is reported explicitly. After a `max_tokens`, `server_timeout` or `pause_turn` stop, `stop_details` contains a `resumption` field whose type is `unavailable`. C# and Go developers see `StopDetails` and `Resumption`, and Java and PHP developers see `stopDetails`.